The availability of MCP tunnels in claude.ai is limited by plan, by access, and by compliance configuration. An MCP tunnel lets an organization add a private Model Context Protocol (MCP) server as a custom connector, and Claude Enterprise is the one plan that includes it. Even on that plan, tunnels work only after the organization gets access, which Anthropic turns on for each organization separately when asked through the Anthropic account team. Some compliance configurations, the HIPAA configuration among them, exclude tunnels altogether.